Intermittent 400 errors hit a real-estate listing agent whenever it returns a tool result to the Claude API. Its storage layer recognizes only certain block types and sometimes returns rows in a different order.

In a tool loop with thinking, on supported models such as Claude Fable 5.1, the outcome depends on what happens to the assistant message that made the call:

- Editing, reordering, or dropping some blocks in a run of thinking blocks produces a 400 error.
- Keeping `thinking` blocks but losing `redacted_thinking` blocks leaves the turn incomplete, which can return a 400 error.
- Removing every thinking block costs Claude that reasoning, even if no error appears.
- Sending the message unchanged lets Claude continue from its reasoning.

Stripping all the blocks is therefore a poor way to silence the errors. The team should store the assistant message intact, with both block types and their original order, and replay it exactly.